**Q: While my compaction call is in flight, can a cleanup job trim old tool results from the early part of the history? That part never gets sent again after the summary lands.**

Hold the cleanup job. It is true that with on-demand compaction on the Claude API (beta `compact-2026-09-04`) nothing before the `compaction` block is sent once you adopt it. The kept turns, however, are still checked against the summarized messages as they stood when you sent the compaction request.

During the wait you keep taking turns against the full history. Trimming an early message in that interval means the history no longer matches the version the compaction request carried, which is the version the check uses for the kept turns' thinking. Only append until the block arrives, then drop the summarized range whole.